**AWS SigV4, GCP access token, and GCP IAP in Claude Tag**

**AWS SigV4**, **GCP access token (with Service Account Key)**, and **GCP IAP (with Service Account Key)** are the cloud credential types for a Claude Tag custom connector, which gives Claude its own credential for a service. **AWS SigV4** makes signed requests to AWS service endpoints with an access key pair. **GCP access token (with Service Account Key)** reaches Google Cloud APIs via a service-account JSON key, and Google Workspace services like Drive and Calendar use it too. **GCP IAP (with Service Account Key)** is for Google Cloud services behind Identity-Aware Proxy.